A quantitative researcher wants to see what functions a market data add-on actually offers Claude before she plans a study around it. Her interest is prices, price history and market conditions.

The Twelve Data connector for Claude exposes 24 tools, the named functions that the connector makes available. Nine of them concern prices and market data:

```
get_price
get_quote
get_time_series
get_technical_indicator
get_earliest_timestamp
get_market_state
get_market_movers
get_market_cap
currency_conversion
```

The other tools of the 24 cover companies, funds, reference data, authentication status and API usage. She doesn't need to memorize the names in order to work: she describes what she needs in plain English, and the connector automatically selects the right endpoint, builds the parameters and returns clean results. The list lets her compare the connector's scope with her study's needs.